**Q: Why would Schwab refuse my end date on an alert query, and how far back can I look?**

Time zone is the thing to check. According to the Schwab read rules in Anthropic's Claude for Financial Advisors plugin, dates for alerts and for the service-request status feed are Eastern Time, and an end date later than the present moment in Eastern Time is refused. The rules tell Claude to leave the end date out, because it defaults to now.

The lookback limit differs between the two. Alerts go back at most 18 months, while the status feed goes back at most 90 days.